The Fax.Plus plugin for Claude, which sends and receives cloud-based faxes, lists four outbox tools in its marketplace entry. They are `list-outbox-faxes`, `get-outbox-fax`, `delete-outbox-fax` and `bulk-update-outbox-faxes`. Their names parallel four other tools in the same listing that lack the word "outbox": `list-faxes`, `get-fax`, `delete-fax` and `bulk-update-faxes`.